Seeing what a risky shell command would change while the command is held is the job of one Claude Code mod in the anthropics/claude-code-playground repository. Commands of this kind include a migration, a force push, `git reset --hard` and `rm -rf`, and the mod offers Proceed and Cancel buttons along with its view of the changes. This mod, a plugin that draws its own UI and is shared as-is, is called `blast-radius`.